Claude Mythos 5.2 and Claude Fable 5.2 have the same capabilities but different entry requirements. Claude Mythos 5.2 is limited to organizations verified through Anthropic's verification programs, such as the Cyber Verification Program; request access by applying to the program that covers your use case or by contacting your Anthropic account team. Claude Fable 5.2 needs no access approval on the Claude API. It is also available on Amazon Bedrock (`bedrock-runtime`), Claude Platform on AWS, Claude Models on Google Cloud (Anthropic managed), Claude Models on Google Cloud (Google managed), and Microsoft Foundry.